**`safeguards_storage` and its Claude Console counterpart**

`safeguards_storage`, a field of `inference_data_privacy` in the Admin API, attaches a customer-owned Amazon S3 bucket to a workspace under Enterprise Frontier Safeguards (EFS, in beta). Attaching instructs Anthropic to store that workspace's Sealed Safety Data in the bucket. The setting is per workspace, so you repeat it for each workspace that should use the bucket. In the Claude Console, the same setting is labeled **Sealed Safety Data storage**. You find it on the workspace's **Data retention** page after selecting the **Enterprise Frontier Safeguards** card.